The engineering director of a media startup is happy for staff to use Opus and Sonnet models in Claude Code, with one exception: the team has not evaluated Opus 5.5 yet. His first idea was to list every acceptable version by hand.

Two settings combined do it more simply. `availableModels` is the allowlist of models users may select, and `deniedModels` blocks specific models even when the allowlist permits them. He puts both in `managed-settings.json`:

```json
{
  "availableModels": ["opus", "sonnet"],
  "deniedModels": ["claude-opus-5-5"]
}
```

The aliases permit the Opus and Sonnet families, and the ID removes Opus 5.5. Claude Code hides Opus 5.5 from `/model`, rejects it as a selection, and the Default option skips it. `deniedModels` needs Claude Code v2.1.283 or later and works only in managed settings.